**After reinstalling the sandbox chart for the `v1beta1` migration, I've got more PVCs than sandboxes. Which ones can go?**

In self-hosted Claude Managed Agents on GKE, a sandbox that was deleted before you updated the owner references leaves its volume behind. Find the leftovers by comparing two lists:

```bash
kubectl -n cma get pvc
kubectl -n cma get sandboxes
```

Look at the volumes named `workspace-<sandbox-name>`. Delete one only when its sandbox is missing from the second list, and leave every other volume in place. Check each name carefully, because a deleted volume's files are permanently gone. Do this cleanup after the owner-reference update, as the final step of the reinstall.